**Claude on Google Cloud: an overview**

Claude on Google Cloud is the offering through which teams run Anthropic's Claude models using Google Cloud's infrastructure, governance, and scaling. Anthropic presents it as a way to build advanced AI agents and to move from prototype to production faster. Under the heading "Built for performance, safety, and scale," Anthropic makes four claims for the offering, all about Claude in general rather than one model version.

The first concerns performance and efficiency. The offering includes dedicated capacity and prompt caching. According to Anthropic, these two features control costs and maximize reliability, so that production workloads run fast and stay predictable.

Safety is the second claim. Anthropic's phrase is "safety at every layer," and it refers to a pairing: Anthropic supplies safety-focused models, while Google Cloud supplies infrastructure, unified governance, and security controls.

The third is about deployment. Claude on Google Cloud runs on serverless infrastructure that scales with the workload, and Anthropic says this lets a team get started immediately. Its summary is "Simple to deploy, made to scale."

Agents are the subject of the fourth claim. Anthropic says teams can deploy agents in production by drawing on three things together: Claude's frontier performance, support for MCP (the Model Context Protocol), and Google Cloud's platform.